An invoicing service in Go lets executed code call its customer lookup tool. The first request succeeds and returns a pending call as a `ToolUseBlock`. The developer runs the lookup and sends the result back, and the Claude API rejects the request. She had copied the model, tools and messages across and left out the container.

This is a rule of programmatic tool calling, the non-beta feature enabled by `AllowedCallers` on a tool: the request that follows a pending call must pass the container id, or the API rejects it. In the Anthropic Go SDK the id is on `response.Container.ID`, and it goes back through the `OfString` side of the container union:

```go
id := response.Container.ID
// in the next anthropic.MessageNewParams:
Container: anthropic.MessageCreateParamsContainerUnion{OfString: anthropic.String(id)},
```

The user message of that same request must contain only `tool_result` blocks.